**Opening and closing XML tags in a Claude prompt**

XML tags, the angle-bracket labels used to structure a prompt on Claude Platform, come in pairs. The opening tag, such as `<new_policy>`, goes before a part of the prompt. The closing tag, `</new_policy>`, goes after that part and carries a slash before the name. Together they show Claude where the part starts and where it ends.

```text
<new_policy>
Returns are accepted within 45 days. Opened electronics can't be
returned. Refunds go to the original payment method.
</new_policy>
```